**`includeSystemMessages` in `getSessionMessages()`**

`options.includeSystemMessages` is a boolean accepted by `getSessionMessages()`, which reads past session transcripts in the TypeScript Agent SDK. It defaults to `false`, so system messages are left out of the result. Setting it to `true` returns system messages, such as compact boundaries, alongside the user and assistant messages. A returned `SessionMessage` has `type: "system"` only when this option is `true`.

```typescript
import { getSessionMessages } from "@anthropic-ai/claude-agent-sdk";

async function readAll(sessionId: string) {
  return getSessionMessages(sessionId, { includeSystemMessages: true });
}
```